**Putting agency infrastructure in front of model requests**

An agency might plan to send Claude Desktop's model traffic through a gateway of its own, or to obtain a key for making model requests. Claude for Government provides neither. Routing through an agency-operated LLM gateway is unsupported, and API keys for model requests are not issued. For visibility, the agency has its network proxy and Claude Desktop's OpenTelemetry export.